A Claude Code user who wants to investigate logs or analyze an incident can do so through the Sumo Logic MCP server. The same server is used to check alerts, review security insights and manage dashboards. These five tasks are the ones that the Claude plugin marketplace listing names for the plugin called Sumo Logic.